**Questions about the numbers in a text embedding**

These questions come up when building retrieval-augmented generation (RAG) for Claude, where text embeddings help find the document chunks that relate to a user's question.

**What is a text embedding?**

It is the meaning of some text, expressed numerically. Converting words and sentences into numbers gives a computer something that it can handle with mathematics.

**Where do the numbers come from?**

Text goes into an embedding model, and a long list of numbers comes out. That list is the embedding. Inputs such as "I'm very happy today!", "That movie wasn't great" and "abcd" each become their own list. The Claude Academy course on Claude with Google Cloud's Vertex AI gives the range of each number as -1 to +1.

**Can I look up what a given number means?**

No. Each number is essentially a score for some quality or feature of the input text, but nobody knows which quality a specific number stands for. The embedding model learns the features during training, and they are neither explicitly labeled nor interpretable to people.

**Why do explanations mention a number for "how happy the text is"?**

That label, like "how much the text talks about oceans", is only a conceptual example. It helps build intuition and does not describe an actual labeled number.

**If the numbers can't be read, what are they good for?**

Comparison. Embeddings capture semantic meaning in a form that lets different pieces of text be compared mathematically. A RAG system compares embeddings to determine similarity, and that is how it finds the chunks most relevant to a question.